A year of exported Access Transparency events passes verification at a translation-agency portal, and its developer concludes that the Activity Feed must still show all of them unchanged. That conclusion goes further than the tool does.

`axt-verify events FILE`, part of Anthropic's verifier for Claude Platform's transparency log (beta), proves at any later date that events you hold, such as your own export or an auditor's sample, are still committed in the log under the current checkpoint, the latest signed summary of its entries. It never re-reads the feed, so it cannot show that an older event was removed from or rewritten on the feed.

To detect that, re-export the same range from the Activity Feed and compare it with the copies you kept. The fresh export can itself be verified with `axt-verify events FILE`.